**Q: The Cube Solver plugin is just a single skill with no outside connection, right?**

No, that is mistaken. The Claude marketplace listing for Cube Solver, the plugin that helps solve a mixed-up 3x3 puzzle cube, names two included components, and one of them does connect to an outside host. The first component is a connector called "Pagespool for Dikcube", which connects to `api.pagespool.com`. The second is the skill, named `cube-solver`, which is meant for use when someone has a mixed-up 3x3 cube and wants to get it solved. Cube Solver is therefore a skill plus a connector, listed together under "What's included".